An agent in Claude Managed Agents may carry on working briefly after the client has asked it to stop. This is expected: an interrupted session runs on to a safe boundary before it becomes idle. So a stop button in an application's interface reflects a request rather than an immediate halt. The event behind that request, and the one with this delayed effect, is `user.interrupt`.